Reporting on a local business or a multi-location brand, down to bookings and food orders per location, falls to the `local-business-insights` skill in the Claude plugin Windsor.ai for Local Business. For a location's views, clicks, calls, direction requests and search keywords, and for its reviews and ratings, local posts and photos, the same plugin provides a skill named `google-business-profile`.